**Agent tools can't reach the gateway or `api.anthropic.com`**

A shell command, web fetch, or http hook that calls `api.anthropic.com`, the inference provider, the gateway, or the OTLP collector could lose access on a third-party (3P) Claude Desktop deployment after version 2.37337.1, released 2026-10-13. Earlier versions added those hosts automatically; that release stopped doing so. The remedy is for the admin to enter each required host in `coworkEgressAllowedHosts`.